Marcus, a special education teacher, finished AI Fluency for pK–12 Educators over the summer. Colleagues now stop him in the hallway with questions, and he has been summarizing what he remembers one person at a time. He would prefer to teach the whole team at once, but knowing material and leading a session on it feel like different skills.

His next step on Claude Academy is AI Fluency for pK-12 Train the Trainer. It builds on AI Fluency for pK–12 Educators and adapts that work into a train-the-trainer format, meaning it prepares educators to facilitate AI fluency learning for other educators. For Marcus, the foundation is familiar, and the new part is leading the workshop. He can use the course's kit to replace the hallway summaries with one session.